**Q: What's the "EFS" thing on a user profile in Claude's User Profiles API?**

EFS refers to Enterprise Frontier Safeguards, a program under which Anthropic approves the entity that a user profile represents and may approve any of the program's features. The `UserProfileEfsProgram` object gives a profile's standing in that program through two fields:

```
features: map[UserProfileEfsFeature]
status: UserProfileProgramStatus
```

`features` is a map keyed by feature, and each `UserProfileEfsFeature` object in it represents one feature of Enterprise Frontier Safeguards. `status` records Anthropic's decision on the entity itself. Approval of the entity and approval of a feature are read separately.